**Q: I expected vault metadata in Claude Managed Agents to take a plain string value in Java. How are entries really added?**

Each entry goes on `VaultCreateParams.Metadata.builder()` through `putAdditionalProperty(key, value)`. The key is an ordinary string, while the value is wrapped with `JsonValue.from(...)`, using the class `com.anthropic.core.JsonValue` from the Anthropic Java SDK.

```java
import com.anthropic.core.JsonValue;

var metadata = VaultCreateParams.Metadata.builder()
    .putAdditionalProperty("external_user_id", JsonValue.from("usr_abc123"))
    .build();
```

Pass the result to `.metadata(...)` on `VaultCreateParams.builder()` before calling the beta method `client.beta().vaults().create(...)`. A vault holds MCP server credentials, and an entry like the one above records which person in your own system it belongs to: `external_user_id` is the key and `usr_abc123` is that user's ID on your side.